Claude Cowork can understand several families of files. Documents and text include .docx, .doc, .pdf, .txt, .md, .html, .json, .csv and .tsv. Spreadsheets are Excel files (.xlsx, .xls, .xlsm), and presentations are PowerPoint files (.pptx, .ppt). Images cover common formats like .png, .jpg, .jpeg, .gif, .svg and .webp. Data and config files include .yaml, .yml, .xml and .toml, and Jupyter notebooks (.ipynb) are understood too. Plugins can be used to view additional files.